You have a Pydantic model or a JSON schema whose constraints go beyond what the Claude API supports for structured outputs, and you want to see the adjusted schema before Claude receives it. `client.messages.parse()` in the Python SDK would send it. What fits is a function that relocates the unsupported constraints into field descriptions and hands the schema back for inspection or changes:

```python
from anthropic import transform_schema

adjusted = transform_schema(my_schema)
print(adjusted)
```

That function, available from the `anthropic` package, is `transform_schema()`.